IT and security teams already govern the applications in their stack, and Anthropic set out to let them handle Claude the same way across its platform and suite of products. To that end, the company launched 28 integrations with security and compliance tools on May 21, 2026. The news appeared under the title "Claude now works with more security and compliance tools" and applied to Claude Enterprise and the Claude Platform.